A developer at a small game studio is building a settings screen where teammates switch on early Claude API features. She wants to know which values the field should accept, and whether a fixed dropdown would cover everything.

The Claude API's Beta reference answers this with the type `AnthropicBeta`, which describes the beta names that can be sent in the `anthropic-beta` header. The type accepts either a string or one of its listed values:

```
AnthropicBeta = string or "computer-use-2024-10-22" or "computer-use-2025-01-24" or "output-128k-2025-02-19" or 54 more
```

Since a plain string is part of the type, her field need not be limited to the listed names, and she can offer a dropdown alongside free text. To learn how to send the header and where to find the name a particular feature needs, she turns to the Beta headers page of the Claude API documentation.